**For logging Inference hooks traffic, which ID do I correlate on? Can I pull structure out of `session_id`?**

In Inference hooks (Claude Enterprise only), each request to your server is a frame, and `request_id` is its opaque per-frame identifier for correlation. It equals the `webhook-id` header, so the body value and that header match.

`session_id` identifies the conversation when such an identifier exists, and it can be null. It is opaque as well, so don't parse it. Take extra care with Claude Code traffic, where `session_id` is a best-effort, client-asserted session identifier: the client supplies the value. Use `request_id` to trace one frame and `session_id` to group a conversation.